**Questions and Answers: Otter's Enterprise Deployment With Claude**

These answers draw on Anthropic's case study of Otter, an AI Meeting Assistant that uses Claude.

*What privacy condition did Otter set before adopting Claude?*
Otter asked for zero data retention with Anthropic as one of its privacy and security requirements. Richard Tasker, Director of Product Management at Otter, said Anthropic agreed and that this "was key for us." He described the Anthropic team as "really accommodating."

*What made enterprise-wide deployment feasible?*
The case study credits two things in combination: Claude's technical capabilities and competitive pricing.

*Why does Otter build many new features on Claude?*
Claude lets Otter experiment quickly, and it gives the company an easy way to gather customer feedback on whether a feature may be useful or not.

*How does Otter's own pricing affect information silos?*
An information silo is knowledge that stays within one team. According to the case study, specialized tools tend to be confined to specific teams because of cost, while Otter's competitive pricing enables company-wide deployment and makes the platform accessible across departments.

*Does everyone need to use the same video meeting platform?*
Tasker's point was that the shared element is the note taker: "The value is in having everybody using the same AI meeting note taker regardless of which virtual meeting platform is used." He explained that this is crucial to seamless information exchange and to handoffs between teams.